Every week, a developer at a pet-grooming scheduling company downloads the access events that Anthropic reports for her organization and counts the rows. She knows that a matching count would miss an event that was edited, or one that was swapped for another.

Claude Platform offers a cryptographic check through the Access Transparency transparency log, read with the Compliance API. It supplies signed checkpoints, which are short statements committing to every entry so far, and Merkle proofs, which tie events and older checkpoints to newer ones. With these she can verify that no Access Transparency event was removed or altered after it was committed to her organization's log. She keeps each checkpoint she verifies and checks later ones against it.

The log is in beta, so its endpoints and response shapes can change. Access Transparency is available to eligible customers.